**Export scripts do not restore data**

`export-addin-data.sh` (macOS) and `export-addin-data.ps1` (Windows) are the scripts in Anthropic's claude-for-msft-365-install plugin that copy a user's Claude Office add-in data to a named folder. They work in one direction only and do not put data back into the add-in. The omission is deliberate, and the plugin's export-data guide gives two reasons for it: writing into Office's storage risks damaging a working setup, and the right move depends on why the data went missing in the first place.